**No way back after cutting off a tunnel**

Before cutting off a compromised MCP tunnel in Claude Enterprise, an Owner should know three consequences. The change can't be reversed. Connectors will have to be added again, and their URLs will be new. The tunnel's tokens stay unrevoked until someone revokes them separately. In exchange, the tunnel's connections are closed. To do it, open **Organization settings > Tunnels**, open the three-dot menu for the tunnel, and select **Archive**.